**Q: First time writing a token provider. What should the Python function look like for Claude on an Azure managed identity?**

It takes no arguments and returns the Microsoft Entra token as a string:

```python
import os
import requests

AUDIENCE = "api://<APP_ID>"

def fetch_entra_token() -> str:
    if endpoint := os.environ.get("IDENTITY_ENDPOINT"):
        response = requests.get(
            endpoint,
            headers={"X-IDENTITY-HEADER": os.environ["IDENTITY_HEADER"]},
            params={"api-version": "2019-08-01", "resource": AUDIENCE},
            timeout=5,
        )
    else:
        response = requests.get(
            "http://169.254.169.254/metadata/identity/oauth2/token",
            headers={"Metadata": "true"},
            params={"api-version": "2018-02-01", "resource": AUDIENCE},
            timeout=5,
        )
    response.raise_for_status()
    return response.json()["access_token"]
```

When `IDENTITY_ENDPOINT` is set (App Service, Functions, Container Apps), that URL is used. Otherwise the call goes to the Azure Instance Metadata Service on VMs and VM Scale Sets. `<APP_ID>` is the client ID of your Claude API audience app registration. Hand the Anthropic Python SDK the function itself, uncalled: `WorkloadIdentityCredentials(identity_token_provider=fetch_entra_token, ...)`. The SDK calls it again for each refresh.